**Q: Can someone give me a curl one-off for deleting a telemetry destination? I'm calling Anthropic's API directly with an API key.**

For the Claude API at `api.anthropic.com`, use the beta Delete a Telemetry Destination endpoint:

```bash
curl https://api.anthropic.com/v1/organizations/telemetry_destinations/$DESTINATION_ID \
    -X DELETE \
    -H 'anthropic-version: 2026-10-21' \
    -H "Authorization: Bearer $ANTHROPIC_API_KEY"
```

Set `DESTINATION_ID` to the destination's `tdst_...` ID and `ANTHROPIC_API_KEY` to your key, which travels as a bearer token in the `Authorization` header. The `-X DELETE` flag sets the method. This command removes the destination and its workspace list, the API stops sending spans to it, and there is no way to restore it. Claude Platform on AWS and Google Cloud (Anthropic managed) use different URLs and credentials.